**Q: anthropic-sdk-python wants modern type syntax, so I should convert every `Optional` and `List` in the files I open, shouldn't I?**

No. The CLAUDE.md contributor guide applies the rule to new code and says not to churn existing code just to convert it.

In new code, write `X | None` and `X | Y` in place of `Optional[X]` and `Union[X, Y]`. Use the builtin generics `list[str]`, `dict[str, Any]`, `tuple[int, ...]`, `set[str]`, and `type[T]`, not `List`, `Dict`, `Tuple`, `Set`, or `Type` from `typing`. Import `Iterable`, `Iterator`, `Callable`, `Mapping`, and the other abstract base classes (ABCs) from `collections.abc`. These two attributes from an example class in the guide show the style:

```python
timeout: float | None = None

retry_on: tuple[type[Exception], ...] = TRANSIENT_ERRORS
```